Measuring every customer against one company-wide average interval fills a churn list with people who order once a year and are perfectly happy. To avoid those false alarms, quietness can be judged against each customer's own usual time between orders. A customer named Dana R., who normally orders every 3 months and has gone 7 months, is "Quiet — worth a call" in one example. This per-customer approach comes from churn-signals.md, a reference file of the review-reputation skill in Anthropic's Small Business plugin.